The `deletion_protection` argument in the Anthropic Terraform provider defaults to `true`. It appears on resources such as `anthropic_workspace`, `anthropic_service_account`, `anthropic_federation_rule`, and `anthropic_skill`, and while it is on, the provider refuses to destroy or replace the resource. The default also covers a resource that you import and one that an earlier provider build created. Each resource's page on the Terraform Registry shows the argument if that resource has it.